A security engineer named Devraj reopened outbound access to Anthropic for two build machines, because a wrapper script on them needed to decode session tokens. He assumes the company proxy still decides where those sessions can send data.

That assumption is wrong. A Claude Code session can reach the Anthropic API directly, skipping the self-hosted Agent Proxy (in public beta), wherever the runner egress rule allows it. A runner that registers directly with Anthropic, for example one started with `--no-agent-proxy-session-tokens`, needs exactly that access. For as long as it stays open, the proxy shouldn't be relied on to limit where sessions send data.

Devraj should keep runners registering through the proxy wherever he can, and treat the two directly registered ones as exceptions on which the proxy is no dependable limit on outbound data.